A legal research assistant keeps long case files in Claude's prompt cache. When Claude Opus 5.5 refuses a turn, the team's own code resends it to Claude Opus 4.8 along with the token from the refusal. The developer wants proof in the logs that the cheaper billing happened.

That token belongs to fallback credit, a beta on the Claude Messages API (header `fallback-credit-2026-07-01`) that bills the retry as if the conversation had been on the second model from the start. The retry's response reports the outcome in `usage.fallback_credit`. A credit that applied has a `status` whose `type` is `redeemed`:

```json
{
  "usage": {
    "fallback_credit": { "status": { "type": "redeemed" } }
  }
}
```

Log this field from the retry, since the retry is the request that redeems the token. The snippet leaves out the token counts that also appear in `usage`.